# Four mistaken assumptions about the lifetime of async scripts

Scripts are how the agent calls tools in a Claude Managed Agents session with async tools (beta, header `managed-agents-2026-04-01`). Each assumption below leads to wrong client logic.

**"When the turn stops, the scripts stop."** Most stops leave them open. They have no time limit, and the thread remains `running` for as long as they work, which accrues runtime. Interrupting the agent ends them. The budget is a partial exception, since the server ends some scripts there itself.

**"Only my interrupt can end a script."** The server also ends one when the agent ends it, when it can't be resumed, when the thread's open scripts together exceed their memory limit, when a rule at the budget cap applies, when an error ends the scripts, or when a stop other than the budget fails a workflow run's thread. In each case the script's open calls are closed, even those waiting for your answer.

**"An open script can always make calls."** After a refusal on the primary thread, every new call fails silently, with no event, until the agent gives a response that isn't a refusal. Sending a message doesn't end those scripts, and the agent can read it while they are open.

**"A `running` thread is making progress."** After a stop other than the budget, the server can pause scripts because too much of their output is unread. If no call waits on you, the primary thread then sits in `running` until it gets a message or an interrupt from you. With neither for a few hours, it gets a `session.error` event and idles with `retries_exhausted`. On a subagent's thread the server ends the paused scripts instead, as it does on the primary thread after an `exhausted` error from outside a model request.